**Q: Which Claude models can continue a cut-off response with a token? Is this GA?**

The feature is called Resumable Messages, and it is in beta rather than generally available, on select models only. It lets a long assistant turn pause and finish in a later request through a resumption token, and it needs the `resumption-2026-10-08` beta header. On the Claude API, support covers Claude Opus 4.8 along with Claude 5 and later models. Don't carry that range over to a cloud platform without checking, since a platform might offer the feature on a smaller set of models. Microsoft Foundry (hosted on Azure), for instance, supports it on fewer models than the Claude API does.